A developer running a math-tutoring app sends word problems to the Claude API and has been pasting "work it out carefully first" into every prompt. She is now about to try a second model and wonders whether her setup will carry over.

Claude Platform has a feature for this called thinking, in which Claude reasons through a problem before it answers. It is configured through the `thinking` field. What a given `thinking` value does depends on the model, so a value that suits her on Claude Sonnet 4.6 needs checking again before she uses it with Claude Opus 5.5. Both models support thinking, which is stable on the Claude API.

For her budget, thinking has no separate price. The reasoning tokens are billed as output tokens, and `usage.output_tokens_details.thinking_tokens` reports how many of them each response used.